**Before I try Ad Library by Markifact in Claude, I assume I have to link my Meta or Google Ads account first, right?**

No. The plugin's listing in the Claude marketplace says: "No ad account connection needed." Ad Library by Markifact works with public ad libraries, namely the Meta Ad Library (Facebook and Instagram), Google Ads Transparency Center, TikTok Ad Library and LinkedIn Ad Library, and its purpose is competitor ad research, which concerns other advertisers' ads. So, going by Markifact's listing, you can search competitors' ads without connecting an advertising account of your own. The plugin does include a Markifact connector, which connects to api.markifact.com.